**The engineer who wrote our Agent Skill knows it best. Can she just sign off on it herself?**

She shouldn't. Enterprise governance of Agent Skills calls for separation of duties, which means authors don't act as reviewers of their own Skills. Assign someone else.

Approval also has two required inputs. One is a security review that follows the review checklist, whose steps include reading all the Skill directory's content, running scripts in a sandbox, and checking for adversarial instructions, network calls, and hardcoded credentials. The other is an evaluation suite, submitted before approval. Her part as the author is to follow Skill authoring best practices and supply that suite.